**Questions and Answers: Taking Action Through the SpotDraft Plugin for Claude**

**What does the SpotDraft plugin connect?**
It joins Claude to a user's SpotDraft workspace. The plugin is listed in the Claude marketplace, where its stated purpose is to let people search, review and manage contracts right inside Claude.

**Can Claude move a contract forward, or only look things up?**
According to the marketplace listing, Claude can do both. Besides retrieving information, it can kick off approvals or send contracts out for signature.

**How many tools does the plugin list, and how do their names divide?**
There are 24 in total. The names of 20 begin with `get_`, and four begin with another verb.

**Which four tools do not start with `get_`?**
They are `add_contract_comment`, `create_contract_approvals`, `create_legal_intake` and `delete_legal_intake`. The first two have contracts in their names, and the last two have legal intake.

**Are those last two the only legal intake tools?**
No. The plugin has four, since `get_legal_intakes` and `get_legal_intake_by_id` sit alongside `create_legal_intake` and `delete_legal_intake`.

**Which tool names mention approvals?**
Two do: `create_contract_approvals` and `get_contract_approvals`.

**Is there a tool with signature in its name?**
None of the 24 names includes the word, although sending contracts out for signature is one of the abilities that the listing describes.